### What does `events.list` give back?

*I found the list method for Claude Managed Agents sessions in the Python SDK. Where are the actual events on the thing it returns?*

They are on its `.data` attribute. Call `client.beta.sessions.events.list` with the session's ID, then loop over `.data`. Each item has a `type` and an `id`:

```python
events = client.beta.sessions.events.list(
    session_id=session.id,
)
for event in events.data:
    print(f"{event.type}: {event.id}")
```

That prints one line per event. This method is the polling route to a session's events, as opposed to holding a live stream open with `client.beta.sessions.events.stream`. Prefer it over a loop built on raw `requests` or `httpx`, whose timeout settings are per-chunk read timeouts and do not limit how long a whole call can last.